Two teammates on a mobile app arrive with different starting points. One knows exactly which habit she wants flagged in the code. The other has spent an hour in a Claude Code session making corrections and can't remember all of them, but wants them to stick.

The `/hookify` command of the hookify plugin, in Anthropic's claude-plugins-official repository, handles both cases, depending on whether it gets arguments. With arguments, it creates a rule (a pattern to watch for plus a message) from those explicit instructions:

```
/hookify Don't use console.log in TypeScript files
```

Without arguments, it analyzes the recent conversation to find behaviors the user has corrected or been frustrated by:

```
/hookify
```

The first teammate uses the form with an instruction. The second runs the bare command in the conversation where the corrections happened.